Your self-hosted Claude Managed Agents backup has loaded cleanly into its test database, and one job remains: deleting that second database, whose name ends in `_restored`. If you run Docker Compose, this command does it:

```bash
docker compose exec -T postgres sh -c 'psql -U "$POSTGRES_USER" -d postgres -c "DROP DATABASE ${POSTGRES_DB}_restored"'
```

If you run Kubernetes, the deletion needs the database administrator login, and the statement to run with it is `DROP DATABASE <database>_restored;`.